Jonas inherited a Claude Desktop bootstrap server, the HTTPS endpoint that returns each user's configuration as JSON. Some templates keep every key at the top level and others nest them. He tracks which is which in file names and wants the response itself to say so.

The optional integer field `$schemaVersion` marks the wire format. A value of `2` means the nested format (bootstrap-config-v2), which the app's own JSON export writes. A value of `1` means the flat format (bootstrap-config-v1). A flat response can state its format like this:

```json
{
  "$schemaVersion": 1,
  "inferenceProvider": "gateway",
  "inferenceGatewayBaseUrl": "https://llm-gateway.example.corp"
}
```

If the field is omitted, the client infers the version from the document's shape: 2 when any cluster key is present, and 1 otherwise. Claude Desktop accepts either format, so Jonas can label his templates without converting them.